**Q: Everyone says "write a detailed prompt" for tool use. What does that look like for a web search tool? I'd love real wording to start from.**

The Claude Cookbook "Tool choice" notebook (published May 15, 2024) has a short example. It offers Claude Haiku 5.5 (`claude-haiku-5-5`) a custom tool named `web_search` through the Claude API and sets `tool_choice` to `{"type": "auto"}`, which leaves the decision to call the tool with the model. The system prompt then steers that decision with these instructions:

```
Answer as many questions as you can using your existing knowledge.
Only search the web for queries that you can not confidently answer.
If you think a user's question involves something in the future that hasn't happened yet, use the search tool.
```

The first two lines say when to hold back, and the last names a case that calls for a search. The full prompt also states today's date.